The owner of a ceramics shop wants an assistant that can answer "will this mug run out before new stock arrives?" Her developer knows the answer takes several lookups, with some arithmetic between them, and wants a worked example before writing anything.

Anthropic's Claude Platform tutorial "Build an agent that thinks across tool calls" covers this shape of problem. It builds a small inventory agent that answers stock questions using a single tool, `get_record`, which fetches a product or supplier record by ID. The agent reasons between tool calls and keeps that reasoning from one turn to the next. Along the way, the tutorial shows where thinking appears in a tool loop, what to send back, and what it costs.

Two things are needed to start: the SDK for the developer's language and a credential for the Claude API. The tutorial's records are made up.